**Q: Am I correct that, under the earnings-analysis skill, an earnings update can mostly skip the company backstory and doesn't have to come with a spreadsheet model?**

That's correct on both counts. According to the earnings-analysis skill in the earnings-reviewer plugin of Anthropic's financial-services repository, an earnings update gives company background only a brief mention and treats an XLS model as optional. The skill's stated audience is clients already familiar with the company. An initiation report is held to a different standard on both points: it devotes 6-10 pages to company background, and an XLS model is required.